**Q: Is there a way to run my Restream live streams from inside Claude?**

Yes. Restream is listed as a plugin in the Claude marketplace at claude.com/marketplace/plugins/restream, where its tagline reads "Create and manage live streams on 30+ destinations." A destination here is a platform that receives your broadcast, such as YouTube or Twitch. The listing has an "Add to Claude" button, and the plugin is meant to let you handle stream creation and management directly from Claude. Its tools include create_event for setting up a stream and list_user_events for seeing the events you already have.